**Q: After I push a new remote download setting, do I need to ask everyone to quit and reopen Claude Desktop?**

No. When a new `remoteFileDownloads` value arrives from device management, the Enterprise Admin Console, or a bootstrap server, Claude Desktop applies it without a relaunch. Moving users from `all` to `limited` for files on an SSH host or in a WSL Code session therefore needs no restart. The key requires Claude Desktop 5.1231.0 or later, and earlier versions don't read it.

A different rule covers devices where the key is unset. If you remove every sign of an administrator from such a device, such as its managed profiles and policies, the app keeps `limited` until its next launch.